To repeat the same Claude Code task without setting it up each time, a developer can configure an automation a single time with its prompt, its repository and its connectors. A schedule, an API call or an event then starts each run. Anthropic calls an automation of this kind a routine, a Claude Code feature that entered research preview on April 14, 2026.